"Quick Probes" is step 6 of the Meeting SDK Unreal 5-Minute Preflight Runbook in the Zoom plugin of Anthropic's knowledge-work-plugins repository. The probes are three short checks. The first is that init/auth succeeds before any join/start attempt. The second is that the join/start flow completes once on the target platform without stale state. The third is that the core media controls (audio, video and share) respond to expected events.